"Backup complete, 100%" is what a board-game publisher's tool prints after saving every conversation it can list for a finished title, just before wiping the workspace. For a project in the new projects experience on Claude Enterprise, that label promises too much.

Such a project holds remote sessions instead of chats. The Compliance API's session list can leave out some older sessions, and Delete project can remove those unlisted sessions anyway. The backup may therefore have gaps, and the permanent delete offers no second chance.

The tool should also export from two more places. One is the project's attachments, through List project attachments. The other is the chats of the project's owner, found by calling List chats with the owner's ID in `user_ids[]` and no `project_ids[]`. Reading needs `read:compliance_user_data` on a Compliance Access Key, and deleting needs `delete:compliance_user_data`.